**When a Java stream goes quiet for 5 minutes**

A Claude API stream that has begun and then delivers nothing for 5 minutes fails in the Anthropic Java SDK. Developers who expect longer gaps can extend the allowance, for instance to 15 minutes, or remove it with `Duration.ZERO`. The change is made on the streaming request, whose `timeout` receives an object like this one:

```java
Timeout.builder().read(Duration.ofMinutes(15)).build()
```

The no-data limit is the `read` value of that `Timeout`.